**Separate workspaces for parallel Claude Code instances**

A separate workspace is a private copy of a project given to one Claude Code instance when several are running in parallel. The pattern has three parts. The instance receives its own copy, it makes its changes there in isolation, and those changes are then merged back into the main project. Because no two instances share files while they work, they cannot modify the same file at the same time, which is what causes conflicting or invalid code.